**When a Claude pilot is finished**

*Our Claude pilot group seems happy. Is that enough to open it up to everyone?*

Good sentiment isn't among the exit criteria. The Pilot phase is ready to close when three things are true: weekly active users are above 70% by week 4, each pilot department has multiple repeatable use cases validated and documented, and your champions (the power users leading adoption) are willing and briefed to run a workshop for their teams.

Moving to broad rollout usually changes three things. The governance posture, meaning how freely skills and plugins move through the organization, tends to shift. Security clears new connectors, and new departments come aboard with champions of their own.